Tenants of a property-management firm ask a chat tool about their building's 50KB handbook. The developer loads the handbook into the system prompt on every call and wants the smallest code change that stops it from being billed at full price each time.

Automatic prompt caching is the simplest option in the Claude API's Python SDK. One top-level `cache_control` argument on `client.messages.create(...)` makes the API cache the last cacheable block of the request.

```python
import anthropic

client = anthropic.Anthropic()
handbook_text = open("handbook.txt").read()

response = client.messages.create(
    model="claude-opus-5-6",
    max_tokens=16000,
    cache_control={"type": "ephemeral"},
    system=handbook_text,
    messages=[{"role": "user", "content": "Summarize the key points"}],
)
```

The argument sits beside `model` and `system`, and its value is `{"type": "ephemeral"}`. The first request still pays full cost. Later requests get the cached portion at a lower price, which depends on the model.